**Q: I'd love for Claude to tell me its approach before touching anything, but clicking through menus every time is tedious. Is there a shortcut in the VS Code extension?**

Yes, the `/plan` command. Normally, in the Claude Code VS Code extension, you switch the permission mode to **Plan** and then send your task. Plan is the mode where Claude describes what it intends to do and waits for approval before changing anything. To do both steps at once, type `/plan` followed by the task in the prompt box:

```text
/plan fix the auth bug
```

Replace the text after `/plan` with your own task. The mode switches to Plan and the task is sent in one step.